**Estimating effort for an Inference hooks security server. Schemas plus signature checks, anything else to budget?**

Budget for operational semantics too: how Inference hooks, a Claude Enterprise feature, behave around your AI security server at run time. They belong to the build alongside the request and verdict schemas and signature verification.

The circuit breaker shows why. Sustained webhook failures attributable to your server trip it, the server stops being contacted, and your **Failure handling** choice applies to every inspected request. Under **Block the request**, your users are blocked until it resets. An HTTP `413` counts as a failure, so with **Send file content** on for file checks (beta), refusing large bodies can trip the breaker. The automatic recovery test request is a prompt, which even a server that handles only files must answer.